Export comes before removal for any attachment worth keeping in a project of claude.ai's new projects experience, because Compliance API deletes cannot be reversed. After a successful removal the file vanishes from API responses and its stored content is erased next. Related content may survive: the file a user originally uploaded can outlast the project's own copy. Claude Enterprise organizations remove the attachment with Delete file, passing the ID that the file has now, since an ID from before the latest save is outdated.